`/law-student:cold-start-interview` is the starting command of the law-student plugin in Anthropic's Claude for Legal repository. It is an about-you interview that covers the student's classes, bar and learning style. Two other commands in the plugin follow the student's own format: `/law-student:case-brief` briefs a case in the format the student prefers, and `/law-student:outline-builder` either builds a new outline or extends an existing one in the student's format.